During a budget review, an admin at a design consultancy blocked private chats with Claude in Slack for three days. Lena, who has no Claude account and had sent her first DM two days before the block, asks whether she still has five days left.

She has two. Claude Tag gives a member without a Claude account 7 days from their first DM billed to the organization, and the 7 days keep counting while a control is off. That holds for all three controls that stop these DMs: the restriction toggle, **Allow direct messages**, and the workspace's enable or respond switch.

Once the admin reverses the change, a member who hasn't reached a limit (7 days, $50 of usage or the lower **Default spend limit**, or 50 sessions) can use Claude in DMs again, and their daily briefs resume. Had the block outlasted Lena's 7 days, her next DM would get a prompt to connect a Claude account.